A crossword publisher has its agent build puzzles toward a stated goal. The "Send to print" button unlocks as soon as the first check finishes, and editors find the grid still changing afterward.

In Claude Managed Agents (beta, header `managed-agents-2026-04-01`), that goal is an outcome, defined with `user.define_outcome`, and its evaluation can take several cycles. `span.outcome_evaluation_start` opens an evaluation, `span.outcome_evaluation_ongoing` is a heartbeat while it runs, and `span.outcome_evaluation_end` closes one cycle.

The result on the end event decides what the button should do. With `needs_revision`, another cycle follows, so the button stays locked. The four terminal results are `satisfied`, `max_iterations_reached`, `failed` and `interrupted`. Because terminal results include `failed` and `interrupted`, the app unlocks printing on `satisfied` and flags the other three for an editor.